A courier dispatcher named Lena gets a call from a customer who says no delivery notice ever arrived. Lena needs to know whether the text went out and what happened to it afterward.

With the Sent connector, which links Claude to the Sent messaging service for SMS, WhatsApp and RCS, Claude can show a message's content, the channel it used, its status and its delivery events. Those events take five forms: queued, sent, delivered, read or failed. A message marked failed tells Lena a different story from one marked read. The connector's message tools are `messages.send`, `messages.get` and `messages.activities.list`. Lena can ask Claude to look up the notice and report which delivery events it recorded.